The design team at a telehealth startup has drawn a consultation screen in the company's own style, with only a few buttons and a step-by-step flow for the visit. Product manager Adaeze wonders whether the Android app should launch with that screen or reach it later.

Her case matches the "Branded healthcare consult" scenario in the Android Meeting SDK skill of the partner-built Zoom plugin for Claude, and that scenario gives an order. The app starts from the default UI, and the stated reason is reliability. Custom UI, meaning the team's own interface for the meeting, is phased in afterwards for two purposes: constrained controls and guided workflows. Following that plan, Adaeze would schedule the first release on the default UI and bring in the reduced button set and the guided visit flow as later phases.